**Q: I saw next-steps suggest `/code-review high`. So it knows which slash commands my session has, and it won't offer one that doesn't exist?**

That's right on both counts. The next-steps plugin, from anthropics/claude-plugins-community, gets its suggestions by asking a fork of the session for likely next prompts. It uses `$.command.list` to put the session's skills and slash commands into that question, covering plugin, user and MCP ones along with their descriptions. A suggestion can therefore take the form `/skill arguments`. If a suggestion names a command the session does not have, the plugin drops it. Telling the suggester about skills and commands is controlled by the `suggestSkills` option, which defaults to `true`.